**After a second approval, which stored values do I overwrite: the ID, the tokens, or both?**

The scopes decide. In Linked billing, a beta Claude Platform feature, the connection ID identifies the link between a customer's Claude organization and one of your user profiles.

When the connection has `billing:attribution` and the customer approves `billing:attribution` again, the code exchange hands back the ID that you already hold, plus a new access token. Overwrite only the token.

When the customer approves other scopes, the exchange ends the earlier connection along with its OAuth tokens. You get a new ID and new OAuth tokens, so overwrite both.

A third case changes nothing: repeating `billing:attribution offline_access` returns `invalid_grant`, and the connection stays as it was.